A travel-itinerary site marks every stopped agent as successful, and now and then a customer receives an empty plan. The developer wants to spot runs that gave up and learn what went wrong.

Claude Managed Agents flags this case on the event stream. A `session.status_idle` event whose `stop_reason.type` is `retries_exhausted` is a terminal failure, unlike `end_turn`, which is normal completion. The client should break out of the loop and then call `sessions.retrieve()` to check the error state. With the TypeScript SDK (beta namespace) and an open session event `stream`:

```ts
let failed = false
for await (const event of stream) {
  if (event.type === 'session.status_terminated') break
  if (event.type === 'session.status_idle') {
    if (event.stop_reason.type === 'requires_action') continue
    failed = event.stop_reason.type === 'retries_exhausted'
    break
  }
}
if (failed) console.error(await client.beta.sessions.retrieve(session.id))
```

The site can then withhold that itinerary and review the logged session.